A museum's kiosk software needs automated testing, and its developer has started defining custom tools by hand: one to click, one to type, one to capture the screen. The list keeps growing.

Anthropic already defines this set. Adding one `{"type": "computer_toolset_20260801"}` entry to `tools` gives Claude the computer use toolset, whose 17 actions are called member tools:

- Observing: `screenshot`, `zoom`, `cursor_position`
- Clicking: `left_click`, `right_click`, `middle_click`, `double_click`, `triple_click`
- Moving and dragging: `mouse_move`, `left_click_drag`, `left_mouse_down`, `left_mouse_up`
- Scrolling: `scroll`
- Keyboard: `type`, `key`, `hold_key`
- Pausing: `wait`

It is a client toolset, so the developer's application runs every call in an environment it controls. The tool isn't currently available in Claude Managed Agents. Claude Opus 4.7, Opus 4.6, Sonnet 4.6, and Opus 4.5 support computer use only through the `computer_20251124` version, which requires a beta header.